Claude Platform's MCP tunnels feature is at the research preview stage, so trying it starts with an access request. The request form is at https://claude.com/form/mcp-tunnels. In a tunnel, a request from Anthropic passes through the tunnel edge to a proxy that you run, and the proxy routes it to your upstream MCP server. MCP tunnels in Claude Enterprise are covered separately from the Claude Platform feature.